**Q: Env var to give all Claude Code session-end hooks more time?**

`CLAUDE_CODE_SESSIONEND_HOOKS_TIMEOUT_MS`, with a value in milliseconds. It explicitly overrides the overall time budget for `SessionEnd` hooks, the ones that run when a session ends. The same value also serves as the timeout for every `SessionEnd` hook that has no `timeout` in its own configuration, replacing the 1.5-second default. For a 5-second budget, start Claude Code like this:

```bash
CLAUDE_CODE_SESSIONEND_HOOKS_TIMEOUT_MS=5000 claude
```

Check your version if hooks still get cut short. Before v2.1.268 the variable affected only the overall budget, and hooks lacking their own `timeout` were still canceled at 1.5 seconds.